When an enabled Claude Code plugin's hooks are missing, one possible cause is a name collision. If a second enabled plugin shares its name, the two don't both get their `hooks/hooks.json` hooks: one set is registered and the other is omitted. To check whether this is what happened, open `/plugin` in Claude Code and look for the note that describes it.